**Two layers of background work in Claude Code**

Claude Code can keep work running in the background at two levels, and a separate environment variable turns off each one.

The first level is background tasks inside a session. Setting `CLAUDE_CODE_DISABLE_BACKGROUND_TASKS` to `1` takes the `run_in_background` parameter away from the Bash, PowerShell, and subagent tools. It also turns off the Ctrl+B shortcut and background runs of forked skills, and Claude Code no longer moves subagents, long MCP tool calls, or timed-out shell commands to the background on its own. MCP tasks and the Monitor tool keep running in the background regardless.

The second level is background sessions. `CLAUDE_CODE_DISABLE_AGENT_VIEW=1` switches off background agents and agent view, which covers `claude agents`, `--bg`, `/background`, and the on-demand supervisor. The `disableAgentView` setting is equivalent. The first variable leaves this level alone, so turning off both levels takes both variables:

```bash
export CLAUDE_CODE_DISABLE_BACKGROUND_TASKS=1
export CLAUDE_CODE_DISABLE_AGENT_VIEW=1
claude
```

Two more variables decide when background shell commands end. When the supervisor stops, restarts, or updates a background session's process, the background shell commands that process started carry over to the session's next process by default. `CLAUDE_CODE_DISABLE_BG_EXIT_HANDOFF=1` (v2.1.196 or later) stops them instead, although backgrounding a session with `←` or `/background` still carries in-flight background work over.

Memory is the other trigger. On macOS and Linux, Claude Code terminates background shells when the operating system reports critical memory pressure and the session has sat idle for 30 minutes with no turn or subagent running. `CLAUDE_CODE_DISABLE_BG_SHELL_PRESSURE_REAP=1` (v2.1.193 or later) prevents that. Windows has no memory-pressure signal, so the variable does nothing there.